The placeholder `text` block in a local session transcript marks the position where binary content was omitted. Anthropic's Compliance API does not include images or other binary content inside session transcripts, which hold user prompts, assistant responses, and tool activity only. For local sessions, meaning sessions on users' machines, the placeholder shows a reader where such content was dropped, although the content itself is not returned.